A researcher at a museum is testing Claude on an online map archive. The pages load slowly, run long and carry labels in tiny print. She asks how Claude can look, pause, move down and see closer.

Four actions in `browser-use-demo`, from Anthropic's claude-quickstarts repository, address this, and all four are shared with computer use, which provides general desktop control. `screenshot` captures the current viewport, the visible area of the browser. `wait` pauses and requires `duration`, given in seconds from 0 to 100, which suits a slow page. `scroll` scrolls in a direction and requires `scroll_direction`, `scroll_amount` and `coordinate`. For the small labels, `zoom` takes a zoomed screenshot of part of the screen and requires `region`, given as x1, y1, x2, y2.